A chief operating officer at a wealth manager sees her analysts spend hours explaining position changes and then start over on the next query. She wants to know what Anthropic says Claude can contribute to that kind of work.

Peter Nolan, Head of Asset and Wealth Management at Anthropic, addressed it in the August 6, 2026 announcement of Millennium's digital risk analyst, an AI teammate that Millennium and Anthropic were co-developing. "Claude can reason through risk positions, explain daily changes, and carry what it learned into the next question," he said. He went on: "Millennium's risk managers will use frontier intelligence to deliver automated recommendations with the goal of saving valuable time." The three abilities are Nolan's description of Claude, and the time saving is stated as a goal for future use, which is how she should report it to her team.